**Briefing: Fixing Retrieval Problems on the Zoom MCP Server**

This briefing covers the troubleshooting advice for transcript and summary retrieval in the zoom-mcp skill, part of the partner-built Zoom plugin in Anthropic's knowledge-work-plugins repository.

**Missing scopes.** A scope is a named permission that a tool call depends on. The skill pairs each of the four retrieval tools with one scope, and its fix for a missing-scope failure is to add the matching one.

For the two meeting tools:
- When `search_meetings` fails with a missing scope, add `meeting:read:search`.
- When `get_meeting_assets` fails with a missing scope, add `meeting:read:assets`.

For the two recording tools:
- A missing-scope failure on `recordings_list` calls for `cloud_recording:read:list_user_recordings`.
- A missing-scope failure on `get_recording_resource` calls for `cloud_recording:read:content`.

**Sparse or low-quality search results.** The skill gives three remedies. The first is to enable Smart Recording and Meeting Summary, which are Zoom AI Companion features. The second is to widen the date window of the search. The third applies only when the user is really after post-meeting recording content, and it is to fall back to `recordings_list`.

**Direct download links.** A recording resource returned by the server may include a direct URL. Such a URL is not public by default, so the skill instructs that it be fetched with the same bearer token. The plugin's README has users export bearer tokens before using the bundled MCP servers, for example:

```bash
export ZOOM_MCP_ACCESS_TOKEN="your_zoom_user_oauth_access_token"
```